To call the earlier model of a family on the Claude API, a request needs that model's exact ID. The Opus model before Claude Opus 5.6 is requested as `claude-opus-5-5`, which is Claude Opus 5.5. Before Claude Sonnet 5.6 comes `claude-sonnet-5-5`, or Claude Sonnet 5.5. The previous Haiku model, preceding Claude Haiku 5.5, is `claude-haiku-4-5-20251001`, known as Claude Haiku 4.5.